The task decomposition example in the Claude Cookbook cost optimization guide (August 9, 2026) splits insurance claim adjudication on the Claude API across two model tiers. Five Haiku 4.5 subagents gather the facts: loss details, policy and exclusions, claim history, the fraud record, and the payout. A single Sonnet call then reads their findings against a rule card, a set of decision rules condensed from the underwriting manual, and outputs a recommended action.